A retail analytics company keeps separate Claude workspaces for forecasting, support chat and internal tools. An alert says that one bucket failed, and the developer has to work out which teams to notify. Her hand-kept spreadsheet of buckets is months old.

The alert is `external_storage.failed`, from organization webhooks (beta, Claude API), about customer-owned storage. It names the bucket in `data.id`, an ID beginning with `estrg_`, but doesn't name the workspaces that use it. The mapping comes from the workspace list in the Admin API:

1. List the organization's workspaces with `include_default=true`, and send the `anthropic-beta: efs-2026-10-01` header.
2. In each workspace, read the `external_storage_id` fields under `inference_data_privacy`.
3. Keep the workspaces where one of those fields equals the event's `data.id`.

Those matches are the workspaces that the failure affects, and the lookup can replace the spreadsheet.